# Platform comparison: running a Managed Agents environment worker

An environment worker is the process that executes an agent's tool calls on your infrastructure when Claude Managed Agents uses a self-hosted sandbox. The feature is in beta on three platforms, under the beta header `managed-agents-2026-04-01`.

| Platform | Status | Worker credential | Note |
|---|---|---|---|
| Claude API | Beta | Environment key | Generated only in the Claude Console |
| Claude Platform on AWS | Beta | The platform's credentials | Console environment keys don't work |
| Claude Models on Google Cloud (Anthropic managed) | Beta | The platform's credentials | You write the worker, which calls the Environments Work endpoints |

## The credential

On the Claude API, the worker proves its identity to its queue with an environment key. You open the environment in the Console and click **Generate environment key**; this is the only route, even if the environment was created by an API call. The worker host then needs two variables:

```bash
export ANTHROPIC_ENVIRONMENT_KEY="sk-ant-oat01-..."
export ANTHROPIC_ENVIRONMENT_ID="env_..."
```

A key like this is not accepted when you reach Managed Agents through a cloud platform.

## The worker software

Prebuilt workers come with the `ant` CLI and with three SDKs: Python, TypeScript and Go. Teams that rent sandboxes from a provider can follow that provider's own platform guide; Cloudflare, Daytona and Modal are among those that publish one. On Google Cloud, plan on building the worker yourself.

## The model

Hosting the sandbox doesn't narrow your model choice. Any Claude model offered in Managed Agents works with a self-hosted sandbox, for example `claude-opus-5-5` or `claude-sonnet-4-6`. The model is a setting on the agent, so you don't configure it on the environment.